To react to what people do in Zoom Team Chat, a chatbot's server checks which kind of interaction triggered each incoming webhook. Form submissions are reported under the event `chat_message.submit`. Clicks on a button come through as `interactive_message_actions`. Messages to the bot and slash commands share one event, `bot_notification`. The Zoom plugin for Claude, in anthropics/knowledge-work-plugins, lists these three user-driven events in its Team Chat webhook guide.